**What an inputs review page prints**

An inputs review page is a hand-written page in the `claude-api` skill's eval tooling on which the user looks over the eval's inputs. It prints four things: every input in full, the id and tags of each one, the question the user is answering, and how to answer. Answers are given in chat, with the user referring to inputs by case id.